`share_status`, `skill_name` and `user_id` are three `filter[]` dimensions on `GET /v1/organizations/analytics/skills`, the Claude API's beta Get Skill Usage endpoint (Claude Enterprise, `read:analytics` scope). A `share_status` value is `organization`, `private` or `public`. A `skill_name` value matches case-insensitively. A `user_id` value is a tagged user id, which begins with `user_`, in the form that responses emit.

```http
GET /v1/organizations/analytics/skills?filter[]=share_status:public
```